An animal shelter's adoption site needs matching write-ups for dog breeds. The developer has been describing the layout to Claude afresh for each breed, and no two cards line up.

Constraining Claude with an example fits this job, since examples are more effective than abstract instructions. The method has two steps: show one specimen of the output structure, then name the real items to process with it. Anthropic's market-intelligence prompt shows a `<competitor>` block for a stand-in company, "Rival Inc", and then asks Claude to analyze AcmeGiant and AcmeDataCo "using this format."

The shelter's version uses a stand-in breed the same way:

```text
Output following this example format:

<breed>
  <name>Sample Hound</name>
  <temperament>A 30-word summary.</temperament>
  <needs>- Bullet points</needs>
</breed>

Now, describe the Beagle and the Greyhound using this format.
```

One specimen covers both breeds, and the last line says which real subjects to fill it with.